**When a new model tops the public scores, I take it as a sign it'll be better for my research. Fair?**

Not according to the Claude Academy course AI Fluency for Scientists (beta), which points out that new models come out often and that their public scores say little about your own work. It teaches a personal benchmark instead: a repeatable way to measure whether AI is improving at the tasks you care about. Learners build a five-task version, and with it they can tell in minutes whether a new model is better at their work. The course also has you decide in advance what you will do when a model does improve.